Would Anthropic warn you if something malicious entered your sandbox image through its supply chain? With self-hosted sandboxes for Claude Managed Agents (beta), it would not, because it has no means of seeing the problem. Anthropic never examines the image you build or the runtime it executes in. Checking what goes into the image falls to whoever operates the sandbox. Among the limits of the shared responsibility model, this is the one stating that Anthropic cannot verify your worker build.